**Checklist, please: per-request log fields for tracking lost thinking on Claude Mythos 5.2?**

Claude Mythos 5.2 has preserved thinking, so editing earlier history makes the Claude API drop or reject later thinking blocks. The `drop_block_probe.py` test script records the following, and production telemetry should match it:

- The conversation id and turn index.
- The number of thinking blocks replayed in the request.
- Every `input_transformations` entry, the response's per-block report of drops and mismatches.
- The `anthropic-thinking-prefix-mismatch` header if present; it is unpublished, so never depend on it.
- The HTTP status, plus the error text on a 400.
- The request id.
- A client-side digest of the bound parts: canonical `system`, name-keyed `tools`, and `messages` up to each replayed thinking block.